**Still linked, but the access token is gone**

Two things happen to a customer who has no refresh token when a Linked billing app's earlier default workspace is archived prematurely. First, within a few minutes, the customer's access token quits working. Second, once the developer selects a new default workspace (the place where requests with customers' own tokens run), the link remains in place. Sending that customer through approval once more, without unlinking, restores them, and this beta feature calls it "approve again." It doesn't cover refresh-token holders, who link again instead.